How long an NDA protects information depends on more than one figure. There is an initial term, a post-term period in which confidentiality duties continue, and sometimes a carveout giving trade secrets longer protection. Claude is instructed to look at all three when it triages an inbound NDA and to apply whatever position the legal team recorded in its playbook. A gap in the playbook on any of them means asking the user. These instructions make up the term and survival check in nda-review, a skill in the commercial-legal plugin of Anthropic's claude-for-legal repository.